**What `succeeded` means once Resumable Messages is on**

`succeeded`, as a result status in a Claude Message Batch, covers both finished turns and paused ones when a request enables the Resumable Messages beta. The status alone therefore can't show that Claude completed the turn. The message's `stop_details` settles it: when `resumption` appears there and its `type` is `available`, the request paused. In that case `token` contains the resumption token needed to continue the turn.